**Whose account does Claude use in a Slack channel?**

When a teammate asks Claude for help in a Slack channel, or in a group DM that Claude belongs to, Claude does not act as the person who asked. It works through accounts of its own: on Slack it is the Claude app, on GitHub it is the Claude GitHub App, and in each other connected tool it has a service account. These accounts make up the Claude Tag agent identity, and setting that identity up is the job of an organization Owner.